Vibrant graphics, music, sound effects and age-appropriate humor are what former elementary school teachers add to AI-generated content once Claude has freed them from routine tasks. Engineers at the same company get to focus on high-level development. This account comes from Tim Novikoff, who called the enhancement work "the type of work they love to do" when describing, for an Anthropic case study, the content creators at his AI tutoring platform, Super Teacher.